**Q: Docs read, credentials in hand. What's left before Claude can use this remote MCP server, and who tells me how to do it?**

One step remains: follow the server-specific connection instructions. They come from the company that provides the server, so look to that company for them. You have already done the first two steps, which are reviewing the server's documentation and securing the necessary authentication credentials.

On the Claude Platform side, the connection uses the Anthropic MCP connector API, which links Claude to third-party servers that offer services and tools remotely over the MCP protocol. If you have not yet reviewed the server's security practices and terms, do so before connecting, and connect only if you trust it. Once connected, its tools follow the same triggering behavior as any other tool.